A general counsel notices that drafts from her company's regulatory tool look different depending on who set it up. Hers carry a formal heading, while a business lead's read like research notes with review checkpoints.

The difference comes from one setup answer. In the `regulatory-legal` plugin of Anthropic's claude-for-legal repository, the cold-start interview asks who will use the plugin day to day. According to the skill, that role feeds every skill's work-product header and output framing. A lawyer gets the header "ATTORNEY WORK PRODUCT." A non-lawyer gets research framing, along with attorney-review checkpoints before regulator-facing steps.

The role is chosen in Part 0 of `/regulatory-legal:cold-start-interview`, from three options: lawyer or legal professional, non-lawyer with attorney access, or non-lawyer without regular attorney access.